After three attempts at editing `~/.claude.json`, Nadia still can't get Claude Code to treat her project as trusted in scripted runs. She has been guessing at the path: first the subfolder she works in, then its parent.

Guessing isn't needed, because Claude Code prints the exact key to set. The key has the form `projects["<path>"].hasTrustDialogAccepted`, and it appears in three places, depending on what was skipped:

- the debug log line for a skipped subagent hook or inline MCP server
- the stderr warning for skipped allow rules, which reads `this workspace has not been trusted`
- the `headersHelper not run` line for a skipped helper on a `.mcp.json` server

Nadia's skipped items are allow rules, so she reruns `claude -p`, copies the key from the stderr warning, and sets it to `true`. Inside a repository, the path is the repository root.